Re-ranking with an LLM such as Claude, in which the model reorders search results after retrieval, comes with three trade-offs according to the Claude Academy course on Claude with Google Cloud's Vertex AI. Accuracy improves, because the LLM can understand context and intent better than pure similarity scores. Latency increases, since an additional LLM call has to complete. Cost is also a consideration, as each search now requires an LLM API call.